An interior designer keeps finding inquiries on Monday that arrived Saturday night. By the time she replies and proposes a meeting, two days have passed, and she still has to copy each contact into her customer records.

In the Claude for Small Business plugin, the `/speed-to-lead` command is built for those off hours. It answers new inquiries on nights and weekends, offers real meeting times in the reply, and logs the inquiries to the owner's CRM, the system that holds her customer records.

One condition applies. Each workflow in the plugin starts in approval mode, so at first Claude drafts and stages replies and nothing sends until she says so. After she trusts the workflow, she can let it run on its own schedule.